**Action validation and logging for Claude computer use**

Action validation checks that an action requested through Claude's computer use tool is safe and valid before your application runs it. Action logging records each action's type, parameters and result for troubleshooting. The first Python function below rejects a `left_click` outside a 1024x768 display, and the second writes one log line for each action:

```python
import logging

display_width, display_height = 1024, 768


def validate_action(action_type, params):
    if action_type == "left_click" and "coordinate" in params:
        x, y = params["coordinate"]
        if not (0 <= x < display_width and 0 <= y < display_height):
            return False, "Coordinates out of bounds"
    return True, None


def log_action(action_type, params, result):
    logging.info(f"Action: {action_type}, Params: {params}, Result: {result}")
```